**Will a drafted email passed through a tool get condensed?**

*My Claude Fable 5 agent hands drafts to users through a `send_to_user` tool. I'm worried about the wording changing, and I wondered if my handler should post-process it or echo the text back.*

Tool inputs are never summarized, so the draft arrives intact. With a client-side send-to-user tool, the input Claude supplies is itself the message to display. Your application has two jobs when the call comes in. First, render that input directly in your UI. Second, return a simple acknowledgement as the tool result. Echoing the full draft back isn't needed, and since the point of the tool is showing content exactly as written, display it as received.